**Q: We spent weeks wiring up MCP servers and writing skills for an agent in a cloud environment. Is that effort wasted once the sandbox moves onto our hardware?**

No. Claude Managed Agents (beta) lets you keep using your skills, your MCP servers and the agent definition after a move from a cloud environment to a self-hosted sandbox. Memory stores make the move as well, with a platform exception: they don't carry over on Claude Platform on AWS or on Claude Models on Google Cloud (Anthropic managed), where only cloud environment sessions can use them. Keep skills distinct from repository skill discovery, which is a cloud environment feature that you give up with a self-hosted sandbox even though your skills themselves carry over.